After creating a Claude Enterprise group with the Admin API, the identifier for later requests is in the response's `id` field, which begins with `rbac_group_`. The same response shows `role_ids` as `[]`, since a new group has no roles, and `source_type` as `"direct"`, since the enterprise and not an identity provider made it. The `name`, `created_at` and `updated_at` fields are also present. This response to `POST /v1/organizations/rbac_groups` is labeled `type: "rbac_group"`.